Getting from a control area to a usable SOX 404 testing workpaper takes four ordered moves: work out which controls are to be tested, decide how large the sample should be, select the sample items, and then build a workpaper for every control. That sequence forms the first four steps of the workflow in sox-testing, the SOX skill of the Finance & Accounting plugin in Anthropic's anthropics/knowledge-work-plugins repository.